A postdoc in neuroscience gets a tidy statistical conclusion from an AI chat, but he cannot see how it was reached, so he redoes the analysis by hand and saves no time at all.

Claude Academy's AI Fluency for Scientists course (beta) addresses this directly. One of its three stated learning goals is asking for answers you can check, with the code, the assumptions and the sources shown, so he can inspect the work instead of repeating it. The other two goals go further. Learners practice getting help with the analysis of sensitive data without sharing the data itself. They also learn to hand off a whole workflow to AI and then test whether the result can be trusted.